# How to Set Response Headers for a Page That Embeds the Zoom Meeting SDK for Web

These steps follow the browser support reference in the Meeting SDK skill of the Zoom plugin, a partner-built Claude plugin in the anthropics/knowledge-work-plugins repository.

**Step 1: Enable COOP/COEP headers if you need SharedArrayBuffer features.** SharedArrayBuffer requires these headers. It is the condition for sending 720p video, for 1080p video to webinar attendees and for background noise suppression, each of which then works on Chrome, Firefox, Safari, Edge, iOS/iPadOS and Android. Sharing tab audio needs it as well, although that feature exists only on Chrome and Edge. Receiving 720p video carries no such requirement.

**Step 2: Allow the SDK in your Content Security Policy (CSP).** This step applies to sites that send CSP headers. The policy that the reference gives is:

```
Content-Security-Policy: 
  default-src 'self';
  base-uri 'self';
  worker-src blob:;
  style-src 'self' 'unsafe-inline';
  script-src 'self' 'unsafe-inline' 'unsafe-eval' https://zoom.us *.zoom.us dmogdx0jrul3u.cloudfront.net blob:;
  connect-src 'self' https://zoom.us https://*.zoom.us wss://*.zoom.us;
  img-src 'self' https:;
  media-src 'self' https:;
  font-src 'self' https:;
```

**Step 3: Watch for the WebAssembly error.** The message looks like this:

```
CompileError: WebAssembly.instantiate(): Refused to compile...
```

To fix it, edit the `script-src` directive and add `'unsafe-eval'`. Where the browser supports it, `'wasm-unsafe-eval'` can be added instead. The policy in step 2 already lists `'unsafe-eval'` in `script-src`.

**Step 4: Separate header conditions from platform limits.** Some gaps come from the platform itself. Tab audio sharing is marked unsupported on Firefox, Safari, iOS/iPadOS and Android. Virtual background is marked supported on Chrome, Firefox and Edge only, and unsupported on Safari, iOS/iPadOS and Android.